**Latest version or a specific version of an agent in a Managed Agents session**

A Claude Managed Agents session can run either the most recent version of an agent or one chosen version. Sending only the ID as a string pins whichever version is latest:

```json
{"agent": "AGENT_ID", "environment_id": "ENVIRONMENT_ID"}
```

When a particular version is needed, an object that specifies both the id and the version (`BetaManagedAgentsAgentParams`) takes the place of the string. Both forms are values of the `agent` body parameter of `POST /v1/sessions` in the beta Claude API. The IDs shown are placeholders.